A content quality lead is being asked to approve an AI tool for publishing pages. Her question is simple: what checks the output before visitors see it, and how does the system learn her company's rules in the first place?

Anthropic's case study on Gradial, which centers on Claude Opus 4.7, covers both. For QA and governance, Claude helps perform brand compliance checks, accessibility validation against WCAG 2.2 (an accessibility standard), and content QA against customer-defined rules. Every output gets validated before it goes live.

The rules come from onboarding. When a customer starts with Gradial, Claude processes brand guidelines, design system documentation and component libraries to extract structured rules, and those rules power the execution work that follows.